Fund minimums and daily cutoff times for net asset value (NAV) pricing are details that Claude is told not to guess when a draft rebalance plan contains a mutual fund order. It flags them and sends the advisor to the custodian or fund company for confirmation. International, high-yield and muni ETFs, being less liquid, get a different flag: check the premium or discount to NAV when the trade is made. Both flags come from the execution feasibility check in the Claude for Financial Advisors skill named portfolio-rebalance-review.